**Worked Example: Drafting an Email Campaign Through Loomi Connect**

Suppose a marketer has connected Claude to Bloomreach with Loomi Connect, the Claude marketplace plugin that lets Claude work with a user's Bloomreach Marketing and Search accounts. She wants an email campaign prepared and asks Claude to look at customer data first.

For that first stage, Loomi Connect offers several customer data tools. Two of them have schemas in their names, `get_customer_schema` and `get_customer_property_schema`. The others are `get_customer_properties`, `get_customer_prediction_score` and `get_customer_recommendations`.

When she is ready, she asks Claude to build the campaign. The plugin's creation tools include `create_email_campaign`, which matches her request, along with `create_sms_campaign`, `create_scenario` and `create_discovery_experiment`.

The campaign that results is a draft. Loomi Connect's write tools create and update Bloomreach Marketing campaigns and scenarios only in draft form, so the email campaign is not live at this point. If she asks Claude to revise it, the update is also made to a draft. The same would hold had she requested an SMS campaign or a scenario.

She might also ask Claude to adjust a filter or a catalog item. The write tools can manage related Marketing objects of that kind where permitted.

The last step takes place outside Claude. Nothing goes live until it is activated in the Bloomreach UI, so she opens Bloomreach, checks the draft and activates it there.